When stakeholders disagree over how much risk a change can carry, the risk of not modernizing serves as the counterweight. A business case and project goals, often set at leadership level, help anchor later tradeoffs about correctness conditions (the certificate) and the route into production (the promotion policy). They also ease what is usually the hardest part of getting started: winning agreement and commitment from owning and dependent teams. Inertia persists because budgets remain hard to estimate, even though tools like Claude Code have shortened timelines. Anthropic's forward deployed engineers set out this view in their September 2026 code modernization guide.